**400K instead of 1M: the auto-compact window in Claude Code on the web**

A window of 400K on auto replaced the earlier 1M for most new cloud sessions that Claude itself starts, according to the January 6, 2027 release of Claude Code, version 2.1.361. Those sessions in Claude Code on the web were made to match the auto-compact window of the user's own session. The command for choosing a different window is `/autocompact`.